An IT administrator who wants proof that Claude Desktop works with Claude for Government on one representative device, or who has only a small group of devices to set up, can do the job by hand. On each device the administrator installs the app, opens its built-in configuration window, and enters the bootstrap address that points to Claude for Government. One consequence to keep in mind is that claude.ai sign-in remains available to the user. This deployment option is called configuring a single machine.